When the kitchen runs out of salmon, a restaurant's ordering chatbot has to stop suggesting it in conversations already under way. The developer's fix rewrites the standing instructions at the top of the request, and reuse of the conversation collapses each time.

On the Claude API, editing the top-level system prompt invalidates the prompt cache from that level on. A mid-conversation system message avoids this on a model that supports it (Claude Sonnet 5 does not). It is a `{"role": "system"}` message appended to the conversation, with the new instruction as its text:

```json
{"role": "system", "content": "The salmon is sold out. Do not suggest it."}
```

The original tools and system prompt stay unchanged, so the cached prefix still matches. The same kind of message can carry a tool definition in a `tool_addition` block, which needs the `inline-tools-2026-09-15` beta header and a platform that accepts it, and can still cause a cache miss under some conditions.